A legal operations coordinator handles a steady stream of routine NDAs. When one has nothing wrong with it, she does not want to scroll through pages of analysis to find that out.

The nda-review skill in Anthropic's commercial-legal plugin, from the anthropics/claude-for-legal repository, covers this with its "Clean NDA rule." If an NDA passes all checks with no flags, the Executive Summary should say only:

```
No red flags identified. Route for signature per standard process.
```

Claude is also told not to produce a lengthy report for a clean NDA. The rule matches the skill's stated purpose: most inbound NDAs are fine, a few have landmines, and legal should read only the ones that matter. The condition is strict, since the short summary applies only when every check passes and nothing is flagged.